**Could I just enter `0.0.0.0/0` as a placeholder in Claude's IP allowlist and narrow it down later?**

No, the list won't take a range that wide. IP allowlisting, a beta feature for Claude Platform and Claude Enterprise organizations, caps how broad a CIDR range (an address plus a prefix length) can be. For IPv4, `/8` is the widest prefix allowed, and for IPv6 it is `/32`. So `203.0.113.0/24` and `2001:db8::/32` both qualify, while `/0` is far beyond the limit.

The total count is capped too: one list holds up to 1,000 entries. A CIDR range can go in as a single entry, so covering a block of adjacent addresses with one range uses fewer slots than listing each address separately.